An inventory dashboard agent is meant to stay on one page. Its developer switched navigation off in the driver's settings, then added an `if` statement inside the driver's navigation method too, worried that a stray call could still get through.

The extra guard is unnecessary. In the browser toolset of the Anthropic Python and TypeScript SDKs (beta), each individual tool is called a member, and members are disabled through `configs`. When Claude calls a disabled member, the SDK refuses the call before your code runs, so the driver's method is never entered.

In TypeScript, where `MyBrowser` is the developer's own driver class:

```typescript
const browser = new MyBrowser(backend, {
  configs: { navigate: { enabled: false } }
});
```

With this setting, a `navigate` call stops at the SDK and does not reach the code that operates the browser.